**The 64,000-token limit that `CLAUDE_CODE_MAX_OUTPUT_TOKENS` can't lift**

A ceiling of 64,000 output tokens applies to one kind of Claude Code request, and raising `CLAUDE_CODE_MAX_OUTPUT_TOKENS` has no effect on it. It covers the non-streaming re-send that Claude Code can make after a streaming request fails. Versions before v2.1.299 ended the turn without a message when a reply was truncated on such a request, so the output looked finished. The cut-off is now reported as `Claude's response exceeded the 64000 output token maximum for a request sent without streaming`.